**EconomicAnalysis and EconomicData Compared**

The Oxford Economics MCP connector, a plugin in the Claude marketplace that connects Claude to Oxford Economics content, comes with two tools. A tool here is a named function that the connector offers to Claude. The two are called EconomicAnalysis and EconomicData, and the plugin's listing distinguishes them by the kind of result that each one gives.

| Point of comparison | EconomicAnalysis | EconomicData |
|---|---|---|
| Form of the result | It provides narrative answers. | It returns numbers. |
| Content | Its answers are grounded in Oxford Economics reports and research. | Its results are economic data and forecasts. |
| Scope named in the listing | The listing describes it by the reports and research behind its answers. | The listing names single indicators and cross-region comparisons. |

EconomicAnalysis is the prose side of the pair. What it provides is an answer in words, and the basis for that answer is what Oxford Economics has written in its reports and research.

EconomicData is the numerical side. It covers forecasts as well as data, and it serves two shapes of request. In the first, the figures concern one indicator, meaning one economic measure. In the second, the figures are compared across regions.

The names themselves mark the division: the tool ending in "Analysis" explains in narrative form, and the tool ending in "Data" returns figures.